**Held-out score rose while the tuning cases got worse. Did I find something that generalizes?**

*Odd result in my Claude app's eval loop, run with few repeats per case. Test is what counts, so I keep it, right? Also, two of my rounds scored the same.*

Don't trust it yet. When train (the cases read while iterating) falls and test (the held-out cases) climbs, the sensible reading at low rep counts is noise. Run the variant a second time. Keep the change if the same pattern appears again, and otherwise let it go. For your tied rounds, the hill-climbing convention is simple: choose the later one.